To forecast spending, an engineer on a train timetable chatbot is writing a small script that predicts whether each Claude Messages API request will reuse stored prompt text. The script needs the real search rules.

Claude prompt caching looks for a cache read as follows:

1. It computes the prefix hash at the breakpoint, the block marked with `cache_control`, and checks for a matching entry.
2. Without a match, it walks backward one block at a time and checks the hash at each earlier position.
3. It examines at most 20 positions per breakpoint, and the breakpoint itself counts as the first.
4. If the window holds no match, checking stops, or resumes from the next explicit breakpoint if there is one.

A breakpoint on block 40 therefore covers blocks 40 through 21. On the Claude API, consecutive `tool_use` blocks count as one position, as do consecutive `tool_result` blocks.